**Counting Microsoft 365 sessions without overcounting**

A report that tallies Claude for Microsoft 365 usage from the Compliance API's local sessions (Claude Enterprise) can rely on `product_surface` values with an app suffix, such as `office_agents/word`. A prefix match would be wrong: it would pull in Google add-in values such as `office_agents/google_docs`, and also sessions whose app was never recorded. Those could belong to Microsoft 365 or to a Google add-in, and nothing else in the response settles it. They carry the bare value `office_agents`.